**Q: I'm a regular developer on the team. Can I hook our GitHub Enterprise Server up to Claude Code myself, or do I need to find someone?**

You need someone with two kinds of access, one on each side of the connection. In your Claude organization, the person must hold the Owner or Primary Owner role. On the GitHub Enterprise Server (GHES) instance, the person must have permission to create GitHub Apps, because the setup creates one there. Both requirements apply, so being an admin on only one of the systems isn't enough. The connection is made once for the organization, and it is available on Team and Enterprise plans.